**Nine variables that could redirect Claude Code to another policy**

Nine environment variables move where Claude Code reads policy and sign-in from. A plugin able to write one of them could aim a later load or launch at a different policy, so plugins a person installs are refused such writes on every build, regardless of what managed settings contain. A related pin is conditional: the launcher's variable is protected from a person's plugin's write or unset only where policy names a launcher. Both refusals come from `sec-default`, the organization security mod that ships inside Claude Code.